A commercial lawyer negotiates data terms in two directions: with customers whose data her company handles, and with vendors who handle her company's data. She wants both sets of positions written down separately.

The privacy-legal plugin in Anthropic's claude-for-legal GitHub repository does this in the "DPA playbook" section of its practice profile, where DPA means data processing agreement. The playbook is split by role. For customer DPAs, where the company is the processor, the columns are "Our standard", "Fallback" and "Never". For vendor DPAs, where it is the controller, they are "We require", "Acceptable" and "Never accept".

Two further entries complete it. "The one thing" holds the DPA term that is an automatic no. A note headed "From the DPA template" records any deltas between the company's template and the positions she stated, because the cold-start interview maps every template term to her answers.